Hassan is writing a laptop setup script for new hires. One step adds an internal MCP server to Claude Code, and the script always stops there, waiting for someone to paste in a secret.

That server requires pre-configured credentials, and adding it with the `--client-secret` flag brings up an interactive prompt for the OAuth client secret. The `MCP_CLIENT_SECRET` environment variable supplies the secret in advance, which avoids the prompt. Hassan sets it earlier in the script, in the same shell that runs the command with `--client-secret`:

```bash
export MCP_CLIENT_SECRET="<oauth-client-secret>"
```

If the server also needs a fixed port for the OAuth redirect callback, `MCP_OAUTH_CALLBACK_PORT` provides it as an alternative to the `--callback-port` flag.